Limiting where chat history could be imported from became possible for administrators of third-party deployments with Claude Desktop v2.26454.0 (2026-10-06). They could name specific Claude.ai organizations, after which unlisted organizations were unavailable and a Claude.ai sign-in was the only import route. The restriction had a side effect to plan for, since file-based import was disabled along with it. The list went in `claudeAiImport.allowedOrganizationUuids`.